A product manager opens a dashboard that Claude made for her. The title and the text are there, but the graph is missing. Her administrator recalls that blocking web fonts only changed the lettering, and expects that blocking script servers should be equally harmless.

The two cases differ. When Google Fonts hosts are blocked, an artifact in Claude Desktop or claude.ai falls back to other typefaces. A blocked JavaScript library has nothing to fall back on, so any portion of the artifact that needs the library doesn't work. Artifacts fetch libraries from `cdnjs.cloudflare.com`, `cdn.jsdelivr.net`, `cdn.tailwindcss.com`, `code.jquery.com`, `unpkg.com` and `cdn.plot.ly`, and from no other external host. To restore the graph, the administrator should check whether these hosts are denied and allow them. If they must remain blocked, the block should use a fast rejection.